**Lovable MCP Server: messaging and inspection tools**

The Lovable MCP Server is the Lovable connector in the Claude marketplace, described there as a way to create, iterate on, inspect, and deploy Lovable projects. It includes two messaging tools and four inspection tools.

Messaging:
- `send_message`
- `get_message`

Inspection:
- `get_diff`
- `list_files`
- `read_file`
- `list_edits`

These six appear consecutively, in this order, in the connector's marketplace tool list.